On Claude Platform, client-side fallback is a beta feature in which SDK middleware handles a refused request by retrying it on fallback models. The developer writes the list of those models, and the SDK does the retrying. Its availability is beta on every platform that offers it: the Claude API, Amazon Bedrock, Amazon Bedrock through bedrock-runtime, Claude Platform on AWS, Claude Models on Google Cloud in both the Anthropic managed and Google managed forms, and Microsoft Foundry.